`aws-external-anthropic:CreateWorkspace` heads the list of five IAM actions suited to a CI/CD role that provisions workspaces on Claude Platform on AWS. The other four are `aws-external-anthropic:GetWorkspace`, `aws-external-anthropic:ListWorkspaces`, `aws-external-anthropic:UpdateWorkspace` and `aws-external-anthropic:ArchiveWorkspace`. All five are allowed on `Resource: "*"`. None of them is an inference permission, so a role that holds only this set can build and maintain workspaces but is not granted model calls such as `POST /v1/messages`.